A Ruby shop builds a bookkeeping assistant that should recall how each small business categorizes expenses. The agent's tools execute on the shop's servers under the `ant` command-line worker, and the saved notes never appear on disk.

The notes live in memory stores, the Claude Managed Agents feature for files that persist across sessions. In a self-hosted sandbox the worker is what mounts them, and only the Python, TypeScript and Go SDK workers do. The `ant` CLI worker doesn't mount stores, and neither do the C#, Java, PHP, Ruby and Rust SDKs, so a rewrite in Ruby would not help. The shop needs a worker in one of the three supported languages, using `EnvironmentWorker` or its `handle_item()` / `handleItem()` / `HandleItem()` method. Self-hosted memory stores are also unavailable on Claude Platform on AWS and Claude Models on Google Cloud (Anthropic managed).